**Since hosted scans and reviews skip our Inference hook, is a developer running a review locally skipped as well?**

No, that one is governed. Inference hooks send a Claude Enterprise organization's governed requests to its AI security server for an allow or deny verdict. The model calls that Anthropic-run features make on their own aren't governed, but these user-driven activities around them are:

* A session that a user opens to fix a Claude Security finding
* The Claude Security plugin in Claude Code
* A review run locally in Claude Code with `/code-review`
* Whatever a user types or uploads while creating a smart report

The ungoverned counterparts are Claude Security hosted scans (beta), Code Review (research preview) on GitHub pull requests, and the calls that build smart reports.